**Q: I assumed a data processing agreement that ticks every GDPR box is good to go. Does Anthropic's dpa-review skill treat it that way?**

No. The dpa-review skill, part of the privacy-legal plugin in Anthropic's claude-for-legal GitHub repository, instructs Claude to answer one question before the term-by-term review begins: does the data flowing through this Data Processing Agreement (DPA) include any federally regulated category? The skill's reasoning is that GDPR and state consumer-privacy law set one floor, while federal sectoral law often sets another that a generic DPA playbook doesn't contain. In its words, a DPA that is GDPR-complete "can still be GLBA-blind, HIPAA-blind, or COPPA-blind," and it adds that a fintech, healthtech, edtech or kidtech counterparty will notice the gap.